**How to set up and run a first pipeline review in Claude Cowork**

These steps produce a scored sheet of open sales opportunities and a review doc for a Monday meeting.

1. **Connect your tools.** In Cowork, go to Customize → Connectors. Connectors let Cowork work directly with your systems, and you control the permissions and access.

2. **Gather the files in one folder.** Drag this week's pipeline export, last week's review doc and your stage definitions into a single folder on your machine, for example:

```
Pipeline / 2026-W17
  pipeline-export-W17.xlsx
  review-doc-W16.docx
  stage-exit-criteria.pdf
```

The two reference files have specific jobs. The stage exit criteria mean that hygiene is scored against your own definitions, and the earlier review doc leads Cowork to follow the format your manager already expects.

3. **Point Cowork at that folder.** It becomes the working folder. Cowork reads its inputs from there and writes the scored sheet and the review doc back to the same place.

4. **Create a project if this is a weekly job.** A Cowork project made from the folder keeps your stage criteria, instructions and memory attached.

5. **Send the prompt.** Claude Academy's sample reads:

```
Score each open opp in this week's pipeline on stage hygiene, whether there's a real next step, and how long it's sat in stage. Flag the at-risk deals and say why in one line each, then write the manager-ready review doc for our Monday pipeline meeting.
```

Look in the working folder for both output files when Cowork finishes.